Wanting a clean slate after a messy configuration, the developer of a comic-script editor plans to remove the app and recreate it over lunch, assuming studios won't notice. The editor uses Linked billing (Claude Platform OAuth, beta) to charge Claude API requests to each studio's linked organization.

Studios would notice. Deletion can't be undone: the client ID stops working, every OAuth token is revoked, and requests that bill a customer are refused. A replacement is a separate app with a new client ID, and it starts in testing, where only listed test users can link. Each studio has to link it again, and the monthly spend caps they set on the old app don't transfer. Correcting the existing app on its **Settings** or **Appearance** tab keeps current customers linked, even when the edit starts a review.